A comic-shop chain's developer is designing one inventory routine and hopes it will serve everybody: store managers on claude.ai, a nightly job on the Claude API, and himself in Claude Code. The routine checks prices online and needs an extra library.

Packaging it as an Agent Skill makes sense, but the runtime environment depends on the product surface where the Skill is used.

| Surface | Conditions |
| --- | --- |
| claude.ai | Full, partial or no network access, depending on user/admin settings |
| Claude API | No network access, no runtime package installation, pre-configured dependencies only |
| Claude Code | Full network access; install packages locally, as global installation is discouraged |

He plans around each row. The nightly version receives prices from the backend and uses only pre-installed packages, and the managers' version copes with a blocked lookup. Custom Skills do not sync across surfaces, so he manages and uploads them separately for each.